**One key set, two ways to deploy it**

An administrator who compares setting values on each device with setting them in the Enterprise Admin Console will find differences in location, delivery and value syntax. The names of the settings are not among those differences. Whichever approach an organization picks for Claude Desktop on third-party (3P), it works from a single list of keys, the one in the product's configuration reference. Only where those keys are entered, how they get to the app and how their values are expressed depend on the deployment.